**A colleague told me the DocuSeal plugin for Claude is meant for teams that just want quick e-signatures and don't want to break off what they're doing. Did she get that right?**

She did. The Claude marketplace listing for DocuSeal says the plugin is "Built for teams that need fast, simple e-signatures without leaving their workflow." That wording is the listing's own description of its audience, and it has three parts: the users are teams, the need is electronic signatures that are fast and simple, and the work stays inside the team's existing workflow. In practice, the DocuSeal plugin lets such a team create templates, send them for signing and track submission status through Claude.